Lucía wants three rules for her engineers: keep Claude out of each project's `secrets` folder, block one model, and turn off workflows. She searched the console's forms and found no fields for them, so she started drafting a file to push to every laptop.

The Enterprise Admin Console has a page for restrictions without a console field. The **Claude Code** page takes JSON in the same format as `managed-settings.json`. Lucía goes to **Organization settings > Products > Claude Code**, enters a JSON object, and clicks **Save changes**:

```json
{
  "permissions": {
    "deny": ["Read(./secrets/**)"]
  },
  "deniedModels": ["claude-opus-4-6"],
  "disableWorkflows": true
}
```

The deny rule blocks reads of the `secrets` folder in the current directory, `deniedModels` blocks `claude-opus-4-6`, and `disableWorkflows` turns off workflows. Developers get the rules in the terminal and VS Code when they sign in. The page accepts only a fixed list of settings, and Claude Code ignores the rest.